At a weekend hackathon, a student's laptop dies and she continues on a borrowed machine where she cannot install anything. Her team is building a trivia-night question generator on Claude, and her job is to get the prompt right while teammates write the app. Passing drafts to a teammate to run costs ten minutes a round.

The Claude Console, at https://platform.claude.com/, is where she can work on her own. It lets a developer craft prompts for Claude and test them directly in the browser, which is all the borrowed laptop offers.

She opens the Console and tries a first draft:

```text
Write five trivia questions about world rivers,
ordered from easy to hard, each with its answer.
```

After reading the result, she changes the wording and tests again. Once the questions are at the right difficulty, she hands the finished prompt to the teammate writing the Claude API integration.